**I thought `confirm` was optional. Adding keyboard support to my Claude desktop driver made the constructor fail. Why?**

Keyboard tools make it mandatory. In the Claude Python and TypeScript SDKs (beta), a subclass of `BetaAbstractComputerToolset20260801` that implements `type`, `key`, or `hold_key` raises a configuration error at construction unless you do one of two things: pass a `confirm` callable, which approves or refuses each call, or turn those tools off with `configs`. Overriding `execute` counts as implementing all three, so that triggers the same check.

In Python, with `MyDesktop` as your subclass, `display` as your desktop wrapper, and `ask_user()` as your own function that asks a person:

```python
desktop = MyDesktop(
    display,
    confirm=lambda context: ask_user(f'Allow the "{context.member}" tool?'),
)
```